**I only subscribe to `vault_credential.deleted`. Will I miss credentials that vanish because their whole vault was removed?**

No, that event covers them. Claude Managed Agents (beta) fires `vault_credential.deleted` whenever a credential is deleted, whether you deleted it directly or it went away as a result of deleting its vault, the per-user collection that held it. Deleting a vault emits `vault.deleted` and also one `vault_credential.deleted` for each underlying credential.

Add a subscription to `vault.deleted` if you also want the vault-level notice. Deletion is a hard delete and the record is not retained, so archive the vault or credential when you need an audit trail. Archival is reported through its own events, `vault.archived` and `vault_credential.archived`.